Credential injection for a Google service-account connector in Claude Tag takes place outside the sandbox rather than within it. After an admin supplies a GCP service-account JSON key through **Custom connector** and saves it with **Connect**, the credential used to call Google's HTTP APIs is added at the network boundary. The part of Claude Tag that performs this injection is called the Agent Proxy.